**Q: Am I right that the playground skill has a template meant for reviewing commits and pull requests?**

Yes. The playground skill, part of the playground plugin in anthropics/claude-plugins-official, includes a diff review template at `plugins/playground/skills/playground/templates/diff-review.md`. It is intended for playgrounds about reviewing code diffs, and it names git commits, pull requests and code changes as the cases it covers. A playground is a self-contained HTML file with interactive controls, a live preview and a prompt that can be copied out. What this template adds is interactive line-by-line commenting, so feedback is attached to individual lines of the diff.